**Is the npm version of Claude Code a JavaScript build that runs on Node?**

*A colleague told me the npm package is a Node app and the standalone installer is the "real" native program. Are they different?*

They are the same program. Installing `@anthropic-ai/claude-code` from npm gives you the identical native binary that the standalone installer delivers. npm fetches it as an optional dependency specific to your platform, for instance `@anthropic-ai/claude-code-darwin-arm64`, and a postinstall step (a script npm runs after the download) links it into place. The `claude` binary you end up with does not invoke Node itself. The package still lists Node.js 18 or later as its requirement, and your package manager has to permit optional dependencies.